**Which places can the Anthropic Ruby client get credentials from? I have an auth token, not an API key.**

An auth token works. Built without arguments, `Anthropic::Client.new` accepts three credential sources:

- the `ANTHROPIC_API_KEY` environment variable,
- the `ANTHROPIC_AUTH_TOKEN` environment variable,
- a profile created by running `ant auth login` with the Anthropic CLI.

In your case, set `ANTHROPIC_AUTH_TOKEN` and construct the client bare:

```ruby
require "anthropic"

client = Anthropic::Client.new
```

That client is the one you use for Claude Managed Agents calls such as `client.beta.agents.create`. One warning applies if you later move to the profile option: through at least gem 2.22.0, the Ruby client never renews an `ant auth login` sign-in.